**Enforcing organization policy in Claude Code**

An organization that wants its security policy and compliance requirements applied across all projects in Claude Code uses managed settings. They cover each machine the organization deploys them to, or where someone signs in with the organization account. The delivery route determines whether cloud sessions, which run on a different machine, are included. A `managed-settings.json` file and an MDM policy don't reach a cloud session, whereas server-managed settings from the claude.ai console do.